**Reaching a system versus knowing something in Claude Code**

Querying a database, controlling a browser, or integrating with Slack requires tools and data access for a system outside Claude Code, plus a connection and authentication. A server speaking MCP, the protocol for external services, supplies the tools and takes care of connecting and authenticating. Following a code review checklist, a deploy workflow, or an API style guide requires knowledge and procedure instead, and the feature that carries those is a skill.